**Q: I've set up Claude Tag in channels before. Where's the Configure page for a Slack group DM? I want to add custom instructions, and maybe fork one of its threads later.**

Neither is available. A Slack group DM, meaning a direct message among several people, has no Configure page, so you can't give it its own instructions or connections as you can for a channel. Claude uses the connections, instructions, and repositories that an admin set for the workspace and the organization.

Forking is also a difference between the two: you can't fork a thread from a group DM. If the work needs dedicated instructions, its own connections, or thread forking, run it in a channel instead of a group DM.